**Code review: wiring a LlamaIndex `MultiModalLLMCompletionProgram` to `AnthropicMultiModal`**

A teammate submitted Python code that reads stock trades from an image into Pydantic objects. `MultiModalLLMCompletionProgram` is the LlamaIndex class that does the extraction, and `AnthropicMultiModal` is LlamaIndex's image-capable wrapper for Anthropic models. In the submission, `image_documents` holds the loaded image and `prompt_template_str` asks for one fund's trades as JSON. `TickerInfo` is a Pydantic model for a single trade, and `TickerList` has a `fund` string and a list of `TickerInfo` objects.

```python
anthropic_mm_llm = AnthropicMultiModal(max_tokens=300)
llm_program = MultiModalLLMCompletionProgram.from_defaults(
    output_cls=TickerInfo,
    prompt_template_str=prompt_template_str,
    multi_modal_llm=anthropic_mm_llm,
    verbose=True,
)
response = llm_program()
```

The review compares it with the Claude Cookbook's LlamaIndex multi-modal notebook, published March 8, 2024.

**Wrong output class.** `output_cls` names the class that the answer is parsed into. `TickerInfo` describes one trade and has no `fund` field. The notebook passes the outer model, `TickerList`, which nests the trades under the fund name.

**Missing images.** `image_documents` is loaded but never given to the program. The notebook supplies the images together with the prompt when `from_defaults` creates the program, and the later call `llm_program()` carries no arguments.

**Correct as written.** The `AnthropicMultiModal` instance with `max_tokens=300` belongs in `multi_modal_llm`, exactly where the notebook puts it. The argument-free call also matches.

The revised version follows the notebook's pattern:

```python
anthropic_mm_llm = AnthropicMultiModal(max_tokens=300)
llm_program = MultiModalLLMCompletionProgram.from_defaults(
    output_cls=TickerList,
    image_documents=image_documents,
    prompt_template_str=prompt_template_str,
    multi_modal_llm=anthropic_mm_llm,
    verbose=True,
)
response = llm_program()
```